A bicycle shop's sales assistant combines a stock lookup function that the shop wrote with a server tool. The developer's loop assumes that each response holds only one kind of call. It rarely misbehaved on Claude Opus 5.5, but on Claude Opus 5.6 stock lookups are skipped more often, always in responses that mix the two kinds.

Claude works with two kinds of tools: server tools, and client tools such as the shop's own function. Claude Opus 5.6 calls server and client tools in the same response more often than Claude Opus 5.5 does. This behavior difference can affect an application even when the API returns no error.

Any application that uses both kinds should check its tool loop, the code that reads tool calls and returns results. The developer should test the loop against responses containing both a server tool call and a client tool call.